"What would it cost to summarize the whole filing cabinet?" asks the finance lead of a shopping-mall operator, and the developer needs a reference number for Claude Opus 5.5.

Anthropic publishes an estimate for 1,000 sublease agreements of 300,000 characters each. With Claude Opus 5.5 the total is about $556 USD, made of two parts:

- Input: 108,000 tokens per agreement at $4.00 per million tokens, or $432 for all 1,000.
- Output: 6,200 tokens per summary, including thinking, at $20.00 per million tokens, or $124.

Reading the documents accounts for most of the spend in this estimate. The developer should present $556 as an approximation, because output length varies by document and from run to run, so the mall operator's actual cost might differ.